**Questions and answers about The Machine plugin for Claude**

*What is The Machine plugin for?*
According to its listing in the Claude marketplace, The Machine connects Claude to the user's own Machine. The listing addresses the reader directly and calls it "your own Machine".

*Does the plugin provide anything besides the connection?*
Yes. The listing says that the plugin comes with skills, and it describes them as "skills that say when and how to use it". The word "it" refers to the user's Machine, so the skills deal with both the occasion for using the Machine and the way of using it.

*Which parts of a user's life and work are covered?*
Four are named: to-dos, promises, people and the way the user writes. The listing's own words are "your to-dos, promises, people and how you write."

*Who makes the plugin?*
The maker is The Machine, which shares its name with the plugin. Anthropic is not the credited maker.

*Where does Anthropic's name appear, then?*
It appears in a label. The plugin is marked "Anthropic verified" in the marketplace, separately from the credit to The Machine as maker.

*Where is the plugin listed?*
It has a page among the plugins of the Claude marketplace, at claude.com/marketplace/plugins/the-machine.